**My agent has been writing memories all week, but `updated_at` on the memory store hasn't moved. Is Terraform showing me stale data?**

An unchanged value is what the documentation predicts in that case. For the `anthropic_beta_memory_store` data source in the Anthropic Terraform provider, `updated_at` is an RFC 3339 string recording when the store itself was last changed, and changes to the store's memories don't update it. The timestamp moves when the store's `name`, `description` or `metadata` is changed, and it also moves when the store is archived. So `updated_at` won't tell you when an agent last wrote a memory, although it will reflect a rename or a metadata edit.